# A four-stage rollout plan for leaving Claude Fable 5

This plan puts the work of moving Messages API traffic onto Claude Fable 5.2 in an order that leaves production for last.

**Stage 1: confirm capacity.** Claude Fable 5.1 and Claude Fable 5 draw on one shared rate limit, and Claude Fable 5.2 has a separate one, so look up your limits for the new model first. Priority Tier supports Claude Fable 5 but not Claude Fable 5.2, so an organization holding a Priority Tier commitment needs a separate capacity plan for the migrated traffic.

**Stage 2: switch the identifier in a test environment.** In Python:

```python
model = "claude-fable-5"  # Before
model = "claude-fable-5-2"  # After
```

**Stage 3: hunt for history edits.** This stage is for code that builds the `messages` array itself. On Claude Fable 5.2, a `thinking` block is valid only while the `system` prompt, `tools` and earlier messages remain as they were. Run a session against `claude-fable-5-2` with the `thinking-binding-controls-2026-08-01` beta header and `prefix_mismatch_behavior: "drop_block"`, which removes affected blocks and lets the session continue. Record `input_transformations` throughout, and correct the cause of each `prefix_binding_mismatch` entry. You can skip the stage when Claude Code, claude.ai, Claude Managed Agents or the Claude Agent SDK manages the history.

**Stage 4: measure again.** Repeat your effort sweep, a comparison of effort levels, on your own evals, and take fresh cost and latency baselines. Read through the system prompts, skills and other instructions you are carrying over, since they were designed for earlier models.

Production traffic moves once all four stages are complete.